Volunteers at a public library built a catalog helper on Claude Opus 5.6 through the Claude API. Its one tool, `find_item`, carried the description "Finds an item" and a bare `query` string. Nothing said whether `query` meant a title, an author or a shelf code.

The remedy is the tool's `description`, the plain text that tells Claude about the tool. A good one explains what the tool does, when to use it, what data it returns and what each parameter means. A stock tool described only as "Gets the stock price for a ticker.", with an unexplained `ticker` parameter, has the same flaw: it is too brief and leaves Claude many open questions about behavior and usage.

```json
{
  "name": "find_item",
  "description": "Searches the library catalog by book title. Use it when a patron asks whether the library owns a book. It returns the branch and the number of copies. It does not place holds.",
  "input_schema": {
    "type": "object",
    "properties": {
      "query": {"type": "string", "description": "Full or partial book title"}
    },
    "required": ["query"]
  }
}
```